`listSessions(projectKey)` is an optional method of a Claude Agent SDK `SessionStore`, the adapter that mirrors transcripts to your backend. It returns entries holding `sessionId` and `mtime`. The SDK calls it from the standalone helper `listSessions({ sessionStore })` and from `query()` or `startup()` when `continue: true` is set. Leaving it undefined has two effects: `continue: true` throws, and `listSessions({ sessionStore })` throws unless the store implements `listSessionSummaries`. The TypeScript signature is:

```typescript
listSessions?(
  projectKey: string,
): Promise<Array<{ sessionId: string; mtime: number }>>;
```